# The alts-brief Skill in Claude for Financial Advisors

Claude for Financial Advisors is an Anthropic plugin of ready-to-run workflows for Claude Cowork, published in the GitHub repository anthropics/claude-for-financial-advisors. One of its skills, alts-brief, prepares a meeting-ready brief on alternative investments ("alts") for a client, household, IRA, trust or named account ahead of a review. The brief shows what is on platform, how it is tracking against the client's goals and what needs attention. It places the alts next to the liquid book, so the advisor sees the whole household and not the alts sleeve in isolation.

Two kinds of system feed the brief. The alts platforms, iCapital, Addepar and CAIS, supply positions, net asset value (NAV) against commitment, called and unfunded amounts, contributions, distributions, subscriptions, redemptions, lockups and the platform's own IRR, TVPI, DPI and RVPI performance measures. The portfolio platform, which is Orion Connect, Addepar or Envestnet, supplies the liquid book and the investment policy statement (IPS) target.

From those figures the skill flags five things: cash needed for capital calls, the alts percentage against target, concentration, unfunded concentration and stale as-of data. Every figure carries a citation to the platform it came from. Three activities are outside its scope: recommending funds, forecasting NAVs or IRRs, and simulating allocation changes.

An advisor can start the skill with "/alts-brief" or in ordinary words. Its listed triggers include "alts brief", "prep the [client]'s alts review", "what's going on with [client]'s PE/private investments" and "how's [client] doing on their alts". Any request to review a household's alternative investment positions before a meeting also triggers it.